**Q: I'm new to the Claude Security plugin for Claude Code. When its Early Reachability Audit says "sensitive", what does it mean?**

A: A path is sensitive when a defect there would be high-consequence. The qualifying properties are:

- parsing or decoding attacker-controlled input (protocol messages, certificates, compressed payloads, file formats)
- cryptographic operations on attacker-supplied material
- memory allocation or indexing driven by attacker-controlled lengths and counts
- credential handling and the authentication decision itself
- session or connection state mutation that persists across messages
- privilege operations, process creation or filesystem access influenced by the input
- execution inside the most privileged process rather than a sandboxed or privilege-separated child

The audit, stage 2 of the plugin's attack-surface-analysis skill, records which properties each path has, with the code that shows it.